**Q: Two sets of rules seem to apply now that my Claude app's hill-climb targets speed. Which one do I follow when they disagree?**

A: The latency-optimization rules win over the ordinary eval hill-climb rules. For quality, hold to the bar that was set for the latency work instead of the loop's usual "within noise of baseline". The two coincide only when nobody gave a bar.

Three more things carry over from the latency work: the tasks it set aside, its final re-run, and its concurrency setting. Timed runs use a fixed concurrency, not a maxed-out one. The latency noise rules apply as well, and any speed difference the loop reports for your Claude-powered app has to clear them.